**Writing a helper that builds image blocks for Claude. Do both source types share the same keys?**

Only `type` is common to both. In the Claude Messages API, an `image` block's `source` takes one of two shapes. The `base64` shape holds the encoded image itself, along with its media type:

```python
{"type": "base64", "media_type": "image/jpeg", "data": image_data}
```

The `url` shape only references the image:

```python
{"type": "url", "url": "https://platform.claude.com/docs/images/vision-example.jpg"}
```

Here `image_data` is the base64 string of the file. The URL example has neither `media_type` nor `data`, so your helper needs a separate branch for each shape. The supported media types are `image/jpeg`, `image/png`, `image/gif`, and `image/webp`.